Finding a hotel and comparing its prices across multiple providers is the job of one listing in the Claude marketplace on claude.com. That listing relies on trivago's metasearch, meaning a search that spans several providers rather than one. It appears under the name Trivago and carries an "Add to Claude" link.